**How do I make sure the Code Modernization plugin can't touch my old code? A promise in the docs isn't enough for me.**

The commands of the Code Modernization plugin for Claude Code never edit your legacy code, but that is a convention. Its README recommends backing the convention with a `.claude/settings.json` file in the workspace that denies edits to the legacy folder and allows them in the output folders:

```json
{
  "permissions": {
    "allow": ["Read(**)", "Edit(analysis/**)", "Edit(modernized/**)"],
    "deny": ["Edit(/legacy/**)"]
  }
}
```

The `preflight` command checks that the deny rule is there. The rule has limits: it matches a symlink's path and not its target's, and it does not cover a script that opens files itself.